**Q: My impression is that the M&A tools in Anthropic's Corporate Counsel Plugin stop once the deal closes. Is that so?**

They don't stop there. The M&A module of the Corporate Counsel Plugin (`corporate-legal`, in the claude-for-legal repository) has a command for post-closing integration:

```
/corporate-legal:integration-management
```

It provides a phased workplan organized around Day 1/30/90/180. It keeps a Required Consents tracker with the deadlines from the purchase agreement. It handles contract assignment at scale, working either from a repository or from a manual list of contracts. It also produces weekly status reports on the integration. The skill behind the command is called integration-management.